The IT lead at a logistics firm holds what he thinks of as the master key for his company's Claude organization, and he cannot work out why it gets him nowhere with one family of administrative calls. His credential is an Admin API key, and the calls are the beta Service Accounts endpoints of the Claude API, which sit under `/v1/organizations/service_accounts`. Admin API keys are not accepted there. Every one of these endpoints requires an OAuth access token with the `org:admin` scope instead.

Switching to a different operation will not help him, because the rule covers all of them: creating, listing, getting, updating and archiving service accounts, and adding, listing and removing their workspaces. He can obtain a suitable token from a workload identity federation rule or by running:

```
ant auth login --scope org:admin
```